The `bundle_credential` object describes a Claude Tag Bundle credential and omits its secret, as does every response from the Claude Tag API (beta, Claude Enterprise organizations only). Its fields are `id`, `bundle_id`, `display_name`, `allowed_hosts`, `path_prefixes`, `auth`, `read_only`, `last_used_at`, `created_at` and `updated_at`. A just-created credential has `last_used_at` set to `null`. For a `bearer` credential, `auth` gives the type and the header names with no values:

```json
"auth": {
  "type": "bearer",
  "headers": [{ "name": "Authorization" }]
}
```